**Q: Which model IDs accept the effort parameter, and is it still experimental?**

Effort, which controls how many tokens Claude spends when responding, has stable status on Claude Platform. These model IDs support it:

- Fable: `claude-fable-5-2`, `claude-fable-5-1`, `claude-fable-5`
- Mythos: `claude-mythos-5-2`, `claude-mythos-5-1`, `claude-mythos-5`, `claude-mythos-preview`
- Opus: `claude-opus-5-6`, `claude-opus-5-5`, `claude-opus-5`, `claude-opus-4-8`, `claude-opus-4-7`, `claude-opus-4-6`, `claude-opus-4-5-20251101`
- Sonnet: `claude-sonnet-5-6`, `claude-sonnet-5-5`, `claude-sonnet-5`, `claude-sonnet-4-6`
- Haiku: `claude-haiku-5-5`

Being on the list does not mean a model offers all five levels, since `xhigh` and `max` are limited to certain models. In the Messages API, set the level with `output_config.effort`.